An operations lead's company has a gadget manufactured in China and sold across the EU. A patent owner has complained, and he asks whether a US-style comparison of claims to the product will settle it.

It will not, according to the infringement-triage skill in the ip-legal plugin of Anthropic's claude-for-legal repository. The skill states that the US claim chart, with its all-elements rule, doctrine of equivalents, prosecution history estoppel and §284/§289 damages, does not transfer to other patent systems.

When non-US jurisdictions are in scope, the skill has Claude say: "This analysis uses the US claim-charting framework. A product manufactured in China and sold in the EU needs CNIPA and EP analysis, not a US claim chart. I can flag the issues a US analysis surfaces, but the infringement and validity calls require [jurisdiction]-specific review."